**Choosing the agent version for an Amazon Bedrock session**

Latest version, exact version, or a modified configuration: a Claude Managed Agents session on Amazon Bedrock (beta) can be created with any of the three. For the latest, send just the agent's ID as a string, and that version is pinned for the session. For an exact version, send an object that holds `id` and `version` together. To change settings for the session, send an object like the one below. Each of these values goes in the `agent` body parameter of `POST /anthropic/v1/sessions`.

```json
"agent": {"type": "agent_with_overrides", "id": "<agent ID>"}
```